Two terminal windows on the same laptop give different results for a museum audio-guide script: one calls Claude with the test settings, the other with the live ones. The developer suspects a caching bug.

The cause is how the Claude SDK and the `ant` CLI choose the active profile, the named configuration file they load. The name resolves in this order:

1. `$ANTHROPIC_PROFILE`.
2. The contents of the one-line file `<config_dir>/active_config`, where `<config_dir>` is the Anthropic configuration directory (`~/.config/anthropic` on Linux and macOS unless `$ANTHROPIC_CONFIG_DIR` is set).
3. The literal name `default`.

One window exported `ANTHROPIC_PROFILE` hours earlier, so it never consults `active_config`. Running `unset ANTHROPIC_PROFILE` there makes both windows agree. Unsetting is safer than blanking, since a variable set to an empty string can occupy its slot in the credential precedence chain. With neither the variable nor the file, the profile named `default` applies.